**I figured I could paste my Anthropic Console API key into the Claude mobile app and pick up my Claude Code work there. My team also runs through Amazon Bedrock. Will either of those work?**

Neither one will. Cloud sessions and Remote Control (the feature that links your phone to a Claude Code session on your computer) both require a claude.ai account. An Anthropic Console API key can't reach them, and a third-party provider such as Amazon Bedrock can't either. In the Claude app for iOS or Android, sign in with the claude.ai account that you already use for Claude Code. If that account belongs to an organization, make sure you're in that same organization on the phone too.